A `model` override in a Claude Managed Agents session (beta), set through `agent_with_overrides`, swaps out the agent's entire `model` object. The agent's own `effort` setting lives in that object and is therefore not carried over. Without `effort` in the override, the session uses the chosen model's default effort level. Adding `effort` inside the override's `model` object selects a specific level, and a level unsupported by that model returns a 400 error.